**Q: Prepping a workstation and picking a project for Enterprise Frontier Safeguards storage on Google Cloud. What do I install, and will any project do?**

Install two tools: Terraform 1.9 or later and the Google Cloud CLI. Terraform is what creates the bucket for Enterprise Frontier Safeguards (beta) customer-owned storage on Google Cloud Storage, whether you connect it in the Claude Console or through the Admin API. Not every project qualifies. Use a Google Cloud project where no automation removes custom roles, grants, or buckets. If a cleanup job in your usual project strips any of those three, that project doesn't meet the requirement while the job does so.